Before rolling out plugin recommendations, an engineering manager named Beatriz worries that her data team will be nagged with the same message every time they open Claude Code in their project folder.

Claude Code caps how often it suggests any one plugin. There are two recurring messages: the spinner tip, shown while Claude responds, and the session-start notification, shown when a `cwd` working-directory signal matches. Counted together, they show a given plugin no more than once in three sessions. After the two have shown that plugin twice in total, the session-start notification stops appearing. Once someone installs the plugin, neither message returns.

The same limits explain what a tester on her team saw: after one suggestion, restarting Claude Code in the same folder showed nothing, even though the plugin's `relevance` signals still matched.